A communications coordinator at a patient support group worries that producing more with AI will mean publishing things she cannot vouch for. Before agreeing to a pilot, she wants to hear how a comparable organization describes what it is aiming for.

David-Alexandre Jost, Chief Technology and Innovations Officer at the Epilepsy Foundation, set out a two-part goal in a Q&A with Anthropic. He wants the Foundation to be an organization where "AI helps us do more of the work that matters." He also wants it to stay confident that what it puts in front of its community is valuable and accurate.

Jost presented this as what he wants for the Foundation, and he described its internal rollout of Claude as a trial. The principle he pairs with the goal is to ground AI in what the organization can stand behind and to keep humans in the loop.